**We have several Claude organizations. With centralized management I can configure SSO and SCIM one time for all of them, right?**

That's right. Under Claude's centralized management, in beta as of November 5, 2026, you manage single sign-on and directory sync (SCIM) once at the parent organization, the level that stands for your company across its Claude Enterprise and Claude Platform organizations. Domain verification and groups are handled the same way. All four are managed in the parent organization's admin console at admin.claude.com instead of in each organization separately.